A clear, conversational professional tone is the fallback for drafted emails when a user has no brand voice guidelines to offer. Claude is instructed to reach that fallback only after asking for guidelines, and to ask only when local settings contain no configured brand voice. Where the settings do hold one, it is applied automatically and the user is informed. This rule is set by email-sequence, a skill of the Marketing plugin in Anthropic's knowledge-work-plugins GitHub repository.